Saved feature flags are what carry a flag-gated Claude Code feature from one session to the next. Claude Code turns some features on through flags fetched from Anthropic, and when it fetches them during a session it saves them on that machine. A feature that was missing in a first session, such as the first one after an install or upgrade, is therefore available the next time you start Claude Code on the same machine. This depends on the fetch having happened in that first session.